At a large logistics company, a support analyst asks the person who owns the company's Claude organization to let her see performance numbers for their published integration. The owner would like to grant that without making her an administrator.

The numbers are in the Claude connector observability dashboard, released in public beta on June 8, 2026 and found under Directory in Organization settings. Access requires Admin or Owner access on a Team or Enterprise plan. Enterprise offers one further route: Owners can delegate access with a custom role that has the Directory management or Libraries permission. Because the company is on Enterprise, the Owner can give the analyst a custom role that carries either of those two permissions. Anthropic describes this delegation for Enterprise only; on a Team plan, the stated requirement is Admin or Owner access.